**My self-hosted Claude Managed Agents server answered with a 400 when I created an environment variable credential. How do I work out what it disliked?**

Read the field name in the error. A self-hosted server enforces rules of its own for environment variable credentials, the kind where a sandbox holds a placeholder and the egress gateway supplies the real secret. A request that violates one of them is rejected with a `400` error identifying the field at fault.

Two of those rules are worth checking. `networking` needs the type `limited`, with each of its `allowed_hosts` also present in the server's `egress.allowed_hostnames`. And `injection_location` has to be included, with the JSON value `{"header": true}`. These are not the only rules, so go by the field that the error names.